An error handler for Anthropic's Compliance API should expect two different responses to a missing or wrong-type key, such as a Developer API key. The usual one is a 404 with the bare message `Not found`. A 401 `authentication_error` comes back instead from exactly two endpoints, the one for organization settings and the one for Security posture:

```text
GET /v1/compliance/organizations/{organization_id}/settings
GET /v1/compliance/organizations/{organization_id}/security_posture
```